A CloudTrail entry whose `userIdentity.principalId` ends in `:anthropic-cmek` and whose `userIdentity.accountId` is `915198916910` matches the expected outside caller of your encryption key on AWS. For any key service, the rule is that calls not made by your team should come from the identity given on that service's setup page. Apply this check to the audit log of the customer-managed key that a Claude Platform workspace uses with Enterprise Frontier Safeguards, a beta feature.